Leila is designing an admin panel for a coworking operator, where staff can view, add, change and remove the settings of each Zoom Phone common area. She drafted four permission names by swapping the verb in one template and wants to check them.

One of the four breaks the pattern. The Zoom plugin's granular scopes reference (anthropics/knowledge-work-plugins repository) lists the OAuth scope, or permission string, for each endpoint. According to it:

- "Get common area settings" uses `phone:read:list_common_area_settings`.
- "Add common area setting" uses `phone:write:common_area_setting`.
- "Update common area setting" uses `phone:update:common_area_setting`.
- "Delete common area setting" uses `phone:delete:common_area_setting`.

Each takes an `:admin` or `:master` suffix, as in `phone:update:common_area_setting:admin`. The read scope has a `list_` prefix and the plural `settings`, while the other three use the singular `common_area_setting`.